**Q: Reviewing a pull request that has a lookup of default Claude models per family. What should each family name point to when nobody gives a version?**

Each unversioned Claude family name has exactly one model ID, so the lookup should match this Python dictionary:

```python
DEFAULT_MODEL = {
    "fable": "claude-fable-5-2",
    "mythos": "claude-mythos-5-2",
    "opus": "claude-opus-5-6",
    "sonnet": "claude-sonnet-5-6",
    "haiku": "claude-haiku-5-5",
}
```

One entry has a condition. `claude-mythos-5-2` is for verified organizations only, so if yours isn't verified, "mythos" should map to `claude-fable-5-2` instead. The version numbers also differ between families: Fable and Mythos default to 5.2, Opus and Sonnet to 5.6, and Haiku to 5.5. Reject any code that builds an ID by attaching one shared version suffix to the family name, since constructed IDs can be wrong and incorrect IDs cause API errors.